**Anthropic-hosted environments and self-hosted Agent Proxy: hosts nothing allows**

An Anthropic-hosted environment in Claude Tag leaves a host unreachable when none of three settings allows it: a domain entry (an allowlisted hostname), a connector (a credential with allowed websites), or the environment's network access setting. A self-hosted Agent Proxy, the component that forwards or blocks Claude's sandbox requests, refuses a request to a host that no domain entry or connector allows. It makes exceptions in a few cases, such as the Anthropic hosts allowed by default.